**How should I lay out sample tickets inside a Claude routing prompt? Just paste a few past emails?**

Pair each one with the answer you expect. In Anthropic's ticket routing prompt, every sample is a `<request>` followed by its correct output in the final format:

```text
<request>Hello! I had high-speed fiber internet installed on Saturday and my installer, Kevin, was absolutely fantastic! Where can I send my positive review? Thanks for your help!</request>

<summary>The user seeks information in order to leave positive feedback.</summary>
<intent>Support, Feedback, Complaint</intent>
```

Including a few worked examples like this is called few-shot prompting. The pairs illustrate how the output should be formatted, and they improve both accuracy and consistency. Past emails work as the request half, provided you add the matching `<summary>` and `<intent>` to each.